Service account keys and personal keys are valid credentials for the legacy Usage and Cost API of Claude Console organizations on one condition: the key must be scoped to the organization. An accepted key carries the permissions of the user or service account that it belongs to. Narrower keys fail the condition. Any key scoped to a single workspace, a workspace key included, doesn't work with `/v1/organizations/usage_report/messages` or `/v1/organizations/cost_report`.